Cyber Verification Program participation is compatible with Enterprise Frontier Safeguards (EFS, in beta), so an organization using Claude can have both. The program's requests are treated differently under the data retention exemption gained from a vendor's link, which lets models that require data retention run under the vendor's Legacy zero data retention: the exemption doesn't cover them. Since some other Anthropic access programs can't be combined with EFS, a company should list the programs that its organizations use for its Anthropic account team or Anthropic support.